The Primary Owner of a research foundation's Claude organization learns that its data and compliance configuration isn't supported for Claude Science (beta) yet. Her staff still want to rescue projects from the closed standalone Claude Science app.

She may be able to let them add that work to Claude anyway. As an Owner or Primary Owner, she goes to **Organization settings > Claude Science**. If **Allow members to add previous Claude Science app work** is available, she can turn it on. If the organization uses custom roles, she also turns on **Add previous Claude Science app work** in **Organization settings > Roles**.

If the setting is unavailable, or she leaves it off, she asks members to keep their own copies of the files and chats they need, which is possible without the standalone app. Members of organizations with HIPAA compliance enabled can't add work after March 31, 2027.